Quantities counted in different units are never added together in the claude-for-manufacturing plugin's trend. If a day's output is 1488 in `each` and 511 in `box12`, as in one sample record, the reader draws two series, or one per unit. The rule belongs to the pulse day record contract, which defines the per-site daily history written by `morning-plant-pulse`, and it applies to the plan and good-output fields, `planned_qty` and `actual_qty`.

```yaml
actual_qty: { each: 1488, box12: 511 }
```